**Still getting a 400 when I remove an admin from our Claude Console org with the Admin API. I've tried an Admin API key and an `org:admin` token. Surely some credential works?**

Not necessarily. Claude Console organizations generally allow admin removal through the Admin API when the right credential is used, so checking your credential first was sensible. In a few organizations, however, that request returns a 400 error whichever credential you send. If yours is one of them, swapping keys and tokens won't change the result.

Treat the 400 as a removal that did not happen. A failed request leaves the access in place, so your offboarding code should report the error instead of marking that admin as removed.